**Q: I've got an orchestrator spawning subagents to research products. They should all add to one cart but browse separately. Surely I just need to pick the right MCP session boundary?**

No session boundary works for that, and SEP-2567 (the Model Context Protocol proposal created 2026-03-11) uses this very scenario to show the limits of session scoping. There are two options, and each one fails:

| Session model | Cart (want shared) | Browser (want isolated) |
| - | - | - |
| Subagents share the parent's session | shared | shared, so state gets clobbered |
| Subagents get their own sessions | isolated | isolated |

A shared session gives you the single order but lets parallel browsing overwrite browser state. Separate sessions protect the browsers but split the cart. The proposal's answer is an explicit identifier for each piece of state.